**Getting command strings and tool input into Claude Code audit events**

Knowing which command ran, which server and tool were called, and what input the tool received takes more detail than Claude Code's OpenTelemetry events carry by default. That extra detail has a cost, because it can be as sensitive as the session content, and the collector must be approved to hold such content before anyone turns it on. Once it is approved, the switch is `OTEL_LOG_TOOL_DETAILS=1`, which can go in the `env` block of managed settings:

```json
{
  "env": {
    "OTEL_LOG_TOOL_DETAILS": "1"
  }
}
```